**Walkthrough: following one dataset row through the claude-cookbooks classification evaluation**

Tracing a single test case shows how the files fit together in the Promptfoo evaluation for the classification guide in Anthropic's claude-cookbooks repository.

**The row.** The test case starts as a row in `dataset.csv`, which holds the same data that the tutorial notebook `guide.ipynb` used.

**The prompt.** A prompt function supplies the prompt. These functions are written in Python so that the evaluation can reuse the VectorDB class from `vectordb.py`. That class is necessary for RAG (retrieval-augmented generation).

**The transform.** After the model responds, the response passes through a transform before it is tested. The transform is defined in the `defaultTest` section of `promptfooconfig.yaml`. It is a Python function that extracts, from the LLM response, the specific output that the evaluation wants to test.

**The tests.** Two tests come into play, and each is kept in a different file according to whether its condition varies. The test defined in `dataset.csv` covers conditions of the evaluation that change with each row. The test defined in `promptfooconfig.yaml` covers conditions that are consistent across all test cases. Promptfoo provides a wide array of built-in tests.

**The result.** When the whole evaluation completes, the row's result appears in the terminal along with those of every other row, and `guide.ipynb` is then used for analysis.